**Seeing which helper consumes the most**

A technical lead at a news aggregator wants to know which of her agent threads burns the most tokens. She has been estimating from text length, which tells her nothing about cache reads or server-run tools.

Each Managed Agents session thread (beta, Claude API) has a cumulative `usage` object. It can include `input_tokens`, `output_tokens`, `cache_read_input_tokens`, `cache_creation` (tokens used to create prompt cache entries, broken down by cache TTL), `list_cost`, `server_tool_use` and `active_seconds`. That last value equals `stats.active_seconds` and is repeated so that usage carries every quantity the thread's cost is priced on.

Her report needs to allow for gaps. The whole `usage` object is null until the thread's first idle transition. `server_tool_use`, which covers server-executed tools, is absent until server-tool tracking is available for the thread, and `list_cost` is absent until cost tracking is available.